Most of last month's balance went unspent, so the developer of a board-game rules helper expected a larger total when her Claude Max plan renewed. Her Claude Console organization shows $100 USD of included API credits again, with nothing carried forward.

This is how the API credits included with Claude Max, Ultra, and Team plans work. They arrive each billing cycle, shortly after the Claude plan payment is processed, and anything unused expires at the end of that cycle with no rollover. On annual plans, the credits arrive monthly and expire monthly, so paying for a year doesn't create a year-long pool.

She has a backlog of rulebooks to process with the Claude API, so she splits it across cycles and runs each portion before the expiry date. That date appears with the amount under **Promotional credits** on the Console Billing page at platform.claude.com/spending/billing.